Integrity verification for Agent Skills combines two practices. The first is checksums: compute them for Skills that have been reviewed, then verify them at deployment time. The second is signed commits, used in the Skill repository to ensure provenance. Both are steps that the organization carries out as part of its versioning strategy for deploying Skills at enterprise scale.